**Q: So a throwaway artifact, the way the Claude Code team thinks of it, gets no maintenance at all. Have I got that right?**

Yes. In the comparison table in Kevin Martin's article "How the Claude Code team uses Artifacts" (December 16, 2026), upkeep for an ephemeral artifact, the team's term for a short-lived one, is listed as "None." Its job is to support one moment, such as a meeting or a review. You and a few others open it at that point in time, and its data is a snapshot. It ends when someone has acted on it. The Claude Code team's examples are a meeting brief or page, a rollout timeline, a review brief, and a mockup.